# Five misconceptions about tools and streamed messages in the Anthropic Java SDK

**"Only special classes can describe a tool."** An arbitrary Java class can serve, provided it is declared in a permitted place. The SDK reads the class structure and generates the tool definition from it, taking the parameters from the fields.

**"The tool keeps the exact spelling of the class name."** The name is converted to snake case, so a class called `ConvertCurrency` supplies the tool name `convert_currency`.

**"Any nested class works."** Only two declarations are allowed: a top-level class or a `static` nested class. The restriction comes from Jackson Databind (`com.fasterxml.jackson.databind`), the library through which the SDK turns tool inputs into instances of the class. Non-static inner classes are something it cannot instantiate.

```java
class Billing {
    static class ConvertCurrency { public String targetCurrency; } // allowed
    class RoundAmount { public String amount; }                    // not allowed
}
```

**"Tool schemas are just documentation."** In tool use with Claude, the developer's JSON schemas are what the model consults to determine when and how to use each external tool or function. It can then answer with call instructions and parameters where it would otherwise produce plain text. The feature also supports a "strict" mode, under which the JSON output follows the schema provided in the input parameters.

**"Streaming means giving up the complete `Message`."** The helper `com.anthropic.helpers.MessageAccumulator` records stream events as they are processed. Create it with `MessageAccumulator.create()`, feed it every event, and call `message()` after the stream to get a `Message` similar to the non-streaming result. For a `BetaMessage`, use `BetaMessageAccumulator` in the same way.